**Three ways of sharing context in Claude Code: Heidi, Emergent and Translucent compared**

When many people in a company build features, the results still have to form one coherent product. "The Claude Code guide for startups," dated August 20, 2026, points to skills for this purpose. It defines them as reusable instruction files that encode a team's standards and context, and says they help keep development aligned as building becomes more democratized and help bring new developers and non-technical employees up to speed quickly. Under the heading "Share skills," it quotes leaders of three companies.

| Company | Speaker | What is shared | What it is used for |
|---|---|---|---|
| Heidi | Dr. Thomas Kelly, co-founder and CEO | Heidi's design system, as reference | Anyone on the team can draft product components, marketing collateral or deck material from Claude Code |
| Emergent | Mukund Jha, co-founder and CEO | A GitHub repo of Claude Code skills, as a shared knowledge base | Quickly bootstrapping a Claude Code session with database and data warehouse location, some schema information and company context |
| Translucent | Jack O'Hara, founder and CEO | An in-house marketplace of specialized internal agents, organized by role, which engineers spin up with Claude Code | Engineering, delivery and sales each get tools built for how they work |

Two of the speakers attached a qualification. Kelly said, "AI that touches the product must clear a much higher bar, which Claude Code helps us meet with more precision." Jha spoke about the upkeep of the files themselves: "it is ok to live with slightly outdated context files as long as the agent can quickly verify and course correct."